**I assumed `external_key.recovered` means "all clear, do nothing." Does my handler need to act on it?**

It should. With Claude's organization webhooks (beta on the Claude API), the response begins the same way for `external_key.recovered` as for `external_key.failed`. Return a `2xx` status to Anthropic first. After that, validate the customer-managed encryption key through the Admin API:

```
POST /v1/organizations/external_keys/{external_key_id}/validate
```

Fill in `{external_key_id}` with the event's `data.id`, the value that starts with `ekey_`, and not the top-level `whe_` event ID. Authenticate with an Admin API key or an access token with the `org:admin` scope. The `status` in the response, `success` or `failure`, determines your next step, and even `success` leaves the individual workspaces to check.